**We're decommissioning a vendor tool that had two Claude keys, one compliance and one admin. Can we just let them lapse?**

Delete them yourself. A Compliance Access Key (`sk-ant-api01-...`) does not expire on its own, so it stays usable until someone removes it. The two key types are removed in different products:

- **Compliance Access Key:** in claude.ai, open **Organization settings**, choose **API**, and delete it in the **Keys** section of that API settings page.
- **Console Admin API key** (`sk-ant-admin01-...`): in the Claude Console, delete it from the Admin keys page at `platform.claude.com/keys/admin-keys`.

Either deletion takes effect on the next request with no grace period, so confirm first that nothing else depends on those keys.